**Tracking meeting invites in the Claude Agent SDK email agent demo**

Parsing calendar invites is the job of the listener `calendar-invite-listener.ts` in one example from an undated UI state proposal for the email agent. A person could accept an invite (`accept-meeting.ts`), decline it (`decline-meeting.ts`) or suggest an alternative (`propose-new-time.ts`). Events would appear as a week calendar (`calendar-week-view.tsx`), a list of upcoming events (`upcoming-events-list.tsx`) or a timeline (`event-timeline.tsx`). The shared state, declared in TypeScript in `meeting-calendar.ts`, starts empty:

```typescript
initialState: { events: [] }
```

Its ID is `meeting_calendar`, and its display name is Meeting Calendar.